Developers pay nothing for a Claude API request that is refused before Claude produces any output. This billing change took effect on June 2, 2026, and it covers Claude Fable 5, whose safety classifiers can decline a request before generation begins. Two conditions identify an unbilled request: Claude generated no output for it, and the response has `stop_reason: "refusal"`.